A regional newspaper runs three jobs on Claude Opus 4.7: suggesting headlines, drafting routine event roundups, and analyzing council budget documents for reporters. All three use identical settings, and the editor wants cheaper output where depth isn't needed.

The effort parameter, set as `output_config.effort` on a Messages API request, controls how many tokens Claude spends on a response. For Claude Opus 4.7, three levels map onto these jobs:

* `low` is efficient but best for short, scoped tasks, so it fits headline suggestions. If a `low` task has multiple sections, such as headline, subhead and caption, give the model an explicit checklist.
* `medium` is for the average workflow that needs good results at reduced cost, such as the roundups.
* `high` is for advanced use cases that still balance intelligence against token consumption, such as the budget analysis. It is often the best balance of quality and token efficiency.